One response from the Claude Enterprise Analytics API might not list every project when you're looking up claude.ai project names. A `next_page` value other than `null` means that more results remain, and passing it as `page` in an otherwise identical request fetches the following set. This paging applies to Get Project Usage and to Get Chat Project Usage alike. Developers who call them through the SDK or the `ant` CLI can let that tool request the pages.